**Worked example: reading a scroll block in the Claude Messages API**

In the Claude Messages API, a call to the computer toolset's `scroll` action is represented by a `ComputerScrollToolUseBlock`. Here is an example, shown without its `caller` field:

```json
{
  "type": "tool_use",
  "id": "example_id-1",
  "name": "scroll",
  "toolset_name": "computer",
  "input": {
    "scroll_amount": 2,
    "scroll_direction": "right"
  }
}
```

Start with the outer fields, which this block has in common with others such as `ComputerScreenshotToolUseBlock`. The `type` of `"tool_use"` marks the block as a tool call. The `toolset_name` of `"computer"` places it in the computer toolset, and `name` identifies the action. The `id` has to match the pattern `^[a-zA-Z0-9_-]+$`, which `example_id-1` does. A full block also has `caller`, of type `ToolUseCaller`. It answers the question of who invoked the call, whether the model itself or a server tool working on the model's behalf.

The `input` is the action-specific part, and here it is a `ComputerScrollInput`. A `scroll_amount` of 2 means two "clicks" of the scroll wheel. The `scroll_direction` is one of the four `ComputerScrollDirection` values, which are `"up"`, `"down"`, `"left"` and `"right"`, and this call uses the last of them.

Two fields are absent, and both absences are allowed because `coordinate` and `text` are optional and nullable. With no `coordinate`, the scroll takes place at the current cursor position. Had one been supplied, the screen would scroll at that (x, y) pixel coordinate. The description of the action also says not to use PageUp/PageDown for scrolling.